**Claude Mythos Preview on Google Cloud**

Claude Mythos Preview is a research preview. On Claude Models on Google Cloud (Google managed), the offering that Google operates as part of Agent Platform, it is offered to invited customers. Project Glasswing, at anthropic.com/glasswing, has more information about it. The preview is listed separately from Claude Mythos 5, 5.1 and 5.2, which are marked as limited availability.